Stolen tokens are worth less when they expire in minutes instead of days, and automated refresh keeps agents running without long-lived secrets. Anthropic's Zero Trust for AI Agents guide offers two routes. Teams lacking public key infrastructure (PKI) expertise can get automated rotation and centralized revocation from cloud-native managed identity services and secret management platforms such as HashiCorp Vault. With enough resources, a Certificate Authority can enroll agents, issue short-lived certificates and keep Certificate Revocation Lists or OCSP responders. The baseline the guide sets is short-lived credentials issued by an identity provider.